# Troubleshooting: the no-PHI record and Enterprise Frontier Safeguards

These entries concern Enterprise Frontier Safeguards (EFS), a beta offering on Claude Platform, and the record Anthropic keeps of organizations that don't process protected health information (PHI).

**"Our organization can't turn on HIPAA readiness."** Check whether it carries the no-PHI record, because an organization with that record is blocked from HIPAA readiness.

**"Nobody remembers making that confirmation."** It happens in the Verification Portal at portal.anthropic.com, where a company confirms which of its organizations process no PHI. The confirmation is usually part of creating an organization there or linking one, so it may have been given during either step.

**"Can PHI go in a different workspace with EFS off?"** It can't. The record applies to the organization as a whole, and a separate workspace doesn't satisfy it. Those workloads belong in an organization that doesn't get EFS.

**"We want the record removed."** Anthropic support is the only party able to remove it. Removal can end the organization's EFS access, and it can cause the organization's API requests to fail, so weigh both effects before asking.

**"How do we avoid getting the record on the wrong organization?"** This matters most for a company that has both a Business Associate Agreement (BAA) and Legacy Zero Data Retention (ZDR), because its current organization might hold PHI already. Such a company keeps the record off that organization in three ways. It doesn't answer **No** to the organization's PHI question, it doesn't link the organization from another one, and it doesn't request the record.